Kwame runs the internal help desk for an engineering department. A ticket arrives from an analyst who typed a command in the Claude Code chat panel in VS Code to report a glitch and got a refusal message rather than a form.

The message in the screenshot reads:

```
Feedback is turned off by your organization's policy or this environment's settings.
```

In the Claude Code VS Code extension, `/bug` and `/feedback` normally open the problem report. When an organization's policy turns product feedback off, both commands display this notice instead, and **Report a problem** doesn't appear in the command menu either.

Kwame can tell the analyst that this is the expected result of that policy. With Claude Code v2.1.284 or later, the same notice also appears if the `DISABLE_FEEDBACK_COMMAND` or `CLAUDE_CODE_DISABLE_NONESSENTIAL_TRAFFIC` environment variable is set.